**Can the assertion callback for self-hosted Claude Managed Agents be left unauthenticated, since it sits on our internal network?**

The server needs an authentication method either way. With `inference.credentials.supplier: oauth_exchange`, `inference.credentials.assertion.auth.type` is required. It sets how the server authenticates to the HTTP callback that returns the signed assertion, and it takes two values:

- `mtls` requires `cert_file` (path of the server's client certificate) and `key_file` (path of that certificate's private key).
- `bearer_file` requires `token_file` (path of a file that holds the bearer token).

All of these sit under `inference.credentials.assertion.auth`, along with the optional `ca_file`, the path of a PEM file with the certificate authorities that the server trusts for the callback.

```yaml
inference:
  credentials:
    assertion:
      auth:
        type: mtls
        cert_file: /certs/client.pem
        key_file: /certs/client.key
```